Mastering an album takes a Rust audio service about six minutes. Its developer wants the assistant to acknowledge the job immediately and keep chatting with the musician. The nearest line in the codebase builds replies with `error_result()`, so he considers copying it and adding a "still working" marker.

For this job, the Claude Messages API offers async tools: answer the call with a `tool_result` block whose `status` is running, then send another block for the same call once mastering finishes. In the Rust SDK, start from `call.result(...)`:

```rust
call.result("Started mastering the album. It is still running.")
    .status(ToolResultBlockParamStatus::Running)
```

`error_result()` is the wrong starting point because it sets `is_error`, and a `tool_result` block can't hold `is_error` together with `status`. The request also has to declare the wait tool in `tools`, which the Rust SDK does with `.add_tool(WaitTool20261101::new().max_wait_seconds(600))`.